Before adding anything new, Tomás, a systems administrator at an architecture firm, reads exactly which actions it exposes. He needs to confirm that he could log problems, read them back, change them, and look up the support staff and equipment involved.

The tool list for the Freshservice plugin in the Claude marketplace answers him. For tickets there are four tools: `createTicket`, `fetchTicket`, `updateTicket` and `fetchTickets`. For agents, the people tickets get assigned to, there are two: `fetchAgent` and `fetchAgents`. For assets there is one: `fetchAssets`.

Tomás notes that tickets have create, fetch and update tools, while the tools named for agents and assets are fetch tools. Tickets and agents each appear with both a singular and a plural fetch tool; assets appear only as `fetchAssets`.